A security team may want ready-made agents, a way to develop its own, and orchestration that spans platforms. CrowdStrike covers the first need with turnkey CrowdStrike agents and the second with AgentWorks. For cross-platform orchestration and natural language interactivity it provides Agentic SOAR. All three come together in CrowdStrike Charlotte AI, the company's agentic security analyst, which is powered by Claude.